A helpdesk product has just received a browser callback: a customer's administrator approved the link to their Claude organization, and the URL carries a short `code`. The back end now needs a credential for calling the Claude API.

In Claude Platform OAuth (beta), that value is an authorization code, and the app exchanges it with a `POST` to `https://auth.claude.com/v1/oauth/token`. A JSON body, with placeholders in capitals, looks like this:

```json
{
  "grant_type": "authorization_code",
  "code": "CODE_FROM_CALLBACK",
  "redirect_uri": "https://helpdesk.example.com/callback",
  "code_verifier": "PKCE_CODE_VERIFIER",
  "client_id": "YOUR_CLIENT_ID",
  "client_assertion_type": "urn:ietf:params:oauth:client-assertion-type:jwt-bearer",
  "client_assertion": "JWT_FROM_IDENTITY_PROVIDER"
}
```

The `redirect_uri` must be the same one sent in the authorization request. The `code_verifier` is the PKCE value whose hash went out earlier as `code_challenge`. The last three fields authenticate the app: the client assertion is a JWT that the app's identity provider issues and signs. A confidential client can send `client_secret` in place of the two assertion fields.